**Running the Python async tools sample, I suspect my terminal isn't showing everything Claude wrote. Can the loop hide text?**

It can. The sample loop for async tools on the Claude Messages API, based on the tutorial "Build an async tool loop", prints `text` blocks and no other type. If text from Claude comes back as a `thinking` block, the user doesn't see it.

Only the display is affected. The loop stores each response's whole `content` in `messages`, thinking blocks included, so the conversation history is complete. To check your suspicion, look at the block types in the response's `content` and compare them with what was printed.